**Q: I keep getting "Failed to download binary" when installing Claude Code on Windows, and the detail says "The process cannot access the file." Should I just keep rerunning it?**

Clear the cause first, then rerun. For the Claude Code Windows install script's messages `Failed to get latest version`, `Failed to get manifest` and `Failed to download binary`, the specific error decides the step. `The process cannot access the file` points to a locked file, and the remedy is to clear the Claude Code downloads folder. Had the detail been a TLS or certificate error instead, such as one mentioning `SSL/TLS secure channel` or `schannel`, you would apply the TLS/SSL connection fixes, for example enabling TLS 1.2 in Windows PowerShell 5.1 or getting your proxy's CA certificate trusted. Once that's done, run the install command again.